**Proceed or block, judged per environment**

A recommendation to proceed or block, together with a status report, is what Claude is asked to give at the end of one sample Claude Code plugin command. The bar depends on the environment. In development only blocking issues are the focus; in staging warnings are acceptable as long as there are no critical issues; in production all checks must pass and the count of critical issues must be zero. These criteria are set by `run-checks.md`, the environment-aware example in the command-development skill of the plugin-dev plugin (anthropics/claude-plugins-official).